People download a solar installer's free guide to home panels, and the sales lead's habit is to ask them at once to book a consultation. Few respond, and he wonders how to pace the approach.

Anthropic's Marketing plugin offers a structure in its email-sequence skill. The lead nurture template runs 4-6 emails over 3-4 weeks. It begins with value-first educational content and moves to pain point identification. Solution positioning with proof follows, then social proof and results. The call to action (CTA) appears in two steps at the end: first a soft CTA such as a trial, demo or resource, and finally a direct CTA to buy, book or sign up.

Under this template, the request to book a consultation belongs in the last email. The skill treats the template as a starting framework and tells Claude to adapt length and content to the user's goal and audience.